**Troubleshooting: the prompt cache didn't reuse the previous prefix (beta Messages API)**

*Symptom.* A follow-up call to `POST /v1/messages` was expected to reuse the cached prefix of an earlier request, and it did not fully do so.

*Where to look.* When the request supplies `diagnostics`, read `diagnostics.cache_miss_reason` in the response. It explains why the prompt cache could not fully reuse the prefix from the request that `diagnostics.previous_message_id` identifies.

*Reasons that name a difference between the two requests:*

- `BetaCacheMissModelChanged`: compare `model`, and compare `speed` too, because a difference in either one produces this reason.
- `BetaCacheMissSystemChanged`: the `system` value is not the same as before.
- `BetaCacheMissToolsChanged`: the `tools` differ. Adding or removing a tool does this, and so does reordering the list.
- `BetaCacheMissMessagesChanged`: `model`, `system` and `tools` all match, but an earlier entry in `messages` is different. The history was altered instead of only being extended at the end.

*Reasons that name no difference:*

- `type: "previous_message_not_found"`: the API holds no stored record of the request that `diagnostics.previous_message_id` points to. This is not evidence that your current request changed.
- `type: "unavailable"`: the API can't give a diagnosis, although it processed the request normally. One case covered here is a request whose `model`, `system` and `tools` match the previous one while another prompt-affecting parameter differs, such as `thinking` or `tool_choice`. Check those parameters yourself.

*If `cache_miss_reason` is `null`.* The diagnosis is still pending. The comparison runs in the background, and the response was serialized before it completed, so don't read this value as a clean cache hit.